You raised the token limit on a restored request, but the Claude API still got the old number. In the Anthropic Go SDK this happens when raw JSON has been attached to a `MessageNewParams` value: from then on, the SDK transmits that JSON and ignores the struct's body fields, even ones you change later. Look for the call that attached it, `param.SetJSON`, which exists in SDK v1.20.0 and later.